**I've been running multi-agent sessions on Bedrock for a while, and I expected each thread's `agent` field to list the whole team of agents. It doesn't. Is something broken?**

Nothing is broken. In the beta Managed Agents API on Amazon Bedrock, a session thread's `agent` field is the resolved agent definition for that one thread, captured as a snapshot when the thread was created. The multiagent roster is not repeated on the thread. To get the roster, read the `agent` of the session that the thread belongs to; the thread's `session_id` field tells you which session that is. Because the thread's `agent` is a creation-time snapshot, it describes the agent as it was when the thread was created.